Dimensions in the Usage and Cost Analytics API (beta) differ in which organization types they cover. `model` and `actor` are examples that apply to every organization. `api_key_id` applies only to Claude Console organizations, and `slack_channel_id` only to Claude Enterprise organizations. An inapplicable dimension is generally `null` on every row, and its filter matches nothing. A few, including `rbac_group_id` and `organization_id`, return an error instead.